Bluenote, a company that builds AI agents on Claude for life sciences organizations, explained through its CEO and Founder, Fatima Sabar, what it gains from working with Anthropic. In Anthropic's customer case study, she said: "Partnering with Anthropic means we can bring the most advanced AI capabilities into life sciences operations—while holding to the highest standards of accuracy, traceability, and quality." The claim is Sabar's own, and it pairs access to advanced AI with three named standards.